**QuickBooks and PayPal Compared in the tax-season-organizer 1099 Example**

In Anthropic's Small Business plugin, the tax-season-organizer skill has a worked example that prepares a list of contractors needing a 1099 for tax year 2024. Its sample payments come from QuickBooks and PayPal. Stripe contributes nothing, because it is not connected and the example skips it.

| | QuickBooks | PayPal |
|---|---|---|
| Payments pulled | Vendor totals, Jan 1 – Dec 31, 2024 | Goods & services payments sent in 2024 |
| Fields shown | Vendor, total paid, 1099 eligibility, EIN/SSN on file | Recipient, total sent, notes |
| How payees appear | By vendor name | By email address or name |
| Sample rows | 5 | 3 |

The two sets of records overlap, so the example cross-references them. A PayPal payment of USD 1,200 to jenna.torres@email.com is tied to the QuickBooks vendor Jenna Torres through the email address and added to her USD 8,400, giving USD 9,600. PayPal can also surface a payee that QuickBooks lacks. Northwind Design, paid USD 2,100, has no QuickBooks entry and is listed anyway.

PayPal raises a reporting question that QuickBooks does not. The example's payment processor note states that PayPal issues its own 1099-K to contractors receiving USD 600 or more in goods & services payments. The business would otherwise issue Form 1099-NEC, which the example applies to contractors paid USD 600 or more for services. The note names Jenna Torres and Northwind Design and does not settle the matter. It asks the accountant to confirm whether a 1099-NEC is still needed for them or whether PayPal's 1099-K covers the obligation. The prep list that contains the note is labeled as not being tax advice.